**Prompt injection risk with MCP servers in Claude Code**

Prompt injection is a risk that comes with Model Context Protocol (MCP) servers that fetch external content. An MCP server gives Claude Code access to tools, databases, and APIs, and one that retrieves outside content can expose you to this risk. For that reason, verify that you trust each server before connecting it to Claude Code.